Code that already prints all of a Claude organization's rate limits can be reused unchanged for a single model. Even though only one entry matches, the Anthropic Python SDK still hands back something to iterate with `for`, and each entry exposes its group type, its models and its limiters. The only difference is the `model` argument given to `client.organization.rate_limits.list`, a Rate Limits API method that requires Admin API credentials.

```python
def show(rate_limits):
    for entry in rate_limits:
        print(entry.group.type, entry.models)
        for limit in entry.limits:
            print(f"  {limit.type}: {limit.value}")

client = anthropic.Anthropic()
show(client.organization.rate_limits.list())
show(client.organization.rate_limits.list(model="claude-opus-5-6"))
```